**The Libraries permission on Claude Enterprise**

Libraries is a row in the roles editor at Organization settings > Roles. On Claude Enterprise, a custom role that includes viewing or managing the organization's libraries lets its members open the organization's plugin settings for claude.ai and Cowork. A role that only views libraries is limited: its members see the settings without the Add menu or Add plugins button, and without the availability settings.